**Who can tell me why our connector failed the Continue with Claude review?** The **Sign-up with Claude** column in the Claude Console says **Not approved**, and my boss thinks we've lost our only chance.

**Answer:** Anthropic support is who you ask for the reason: https://support.claude.com/en/articles/9015913-how-to-get-support. Your boss can relax about the one-shot worry, because a **Not approved** connector can go through review again. You're allowed to make a new request for sign-up from your connector, the beta feature that shows a **Continue with Claude** dialog box to people who add it. A sensible sequence is to get the explanation from support, address it, and then request the review again.